**Sending Ankra notifications to chat and paging tools**

Getting Ankra's platform notifications into PagerDuty, Discord, Slack, Microsoft Teams or a custom webhook takes a destination and a routing rule. A destination is created as either a webhook URL or a bot channel, and a rule filters the notifications, for example by kind. Within the Ankra plugin for Claude, this setup belongs to the skill named `ankra-alerts-webhooks`.